In a Java service for a municipal tree-planting map, a small record called `RepoInfo` holds an address, a folder name and a secret. The developer wrote it himself and now has to turn it into something an agent session understands.

The matching type in the Anthropic Java SDK for Claude Managed Agents is `BetaManagedAgentsGitHubRepositoryResourceParams`, which describes a GitHub repository to be mounted on a session. Its builder takes the same three pieces: `url` for the repository address, `mountPath` for where it is mounted, and `authorizationToken` for the GitHub token.

```java
import com.anthropic.models.beta.sessions.BetaManagedAgentsGitHubRepositoryResourceParams;

var repo = BetaManagedAgentsGitHubRepositoryResourceParams.builder()
    .url("https://github.com/org/repo")
    .mountPath("/workspace/repo")
    .authorizationToken("ghp_your_github_token")
    .build();
```

He then passes `repo` to `.addResource(...)` on `SessionCreateParams.builder()` and creates the session with the beta call `client.beta().sessions().create(...)`.